Consider a Claude Tag channel whose Terraform configuration declares `model` but omits `instructions`. A colleague changes both outside Terraform, in claude.ai or Slack. Afterward, `model` is restored to the declared value and `instructions` is cleared, so neither edit remains. Changes to `enabled`, `environment_id`, and `guest_policy` meet the same outcome: restored if declared, cleared if omitted. The operation responsible is the next Terraform apply. Workspace resources work this way too, and the underlying API is a beta for Claude Enterprise organizations only.